Chidi is a sales engineer, so his company put him in both the "Sales" group and the "Engineering" group. One has a small monthly AI cap and the other a large one. His admin, Rosa, isn't sure which applies and considers removing him from one group just to be safe.

Claude Enterprise has a setting for this case. When a user belongs to multiple groups with different spend limits, the Multi-group spend limit setting, found under Spending defaults, controls whether the higher or the lower limit applies. Rosa picks the behavior she wants and leaves Chidi in both groups.

The comparison isn't only between the two groups: the seat-type default limit is included in it as well. An individual limit on Chidi's account would override the group limits regardless of which is higher, and an org-wide limit remains the hard ceiling.